**anthropics/claude-code-monitoring-guide**

The GitHub repository anthropics/claude-code-monitoring-guide contains the Claude Code ROI Measurement Guide, where ROI stands for return on investment. Its README describes the guide as a complete walkthrough with four tasks: setting up telemetry, measuring costs, tracking productivity and calculating ROI. All four apply to Claude Code usage, and the guide frames them around implementing Claude Code in a development organization.